**Q: I'm writing a client-side throttle for the Claude API and want to model the server's behavior. Which rate limiting algorithm does it use?**

The Claude API uses a token bucket algorithm for rate limiting. The caps being enforced are a maximum number of requests per minute (RPM) and a maximum number of tokens per minute (TPM), and they depend on the usage tier your organization has been placed on. The Rate limits guide at `https://platform.claude.com/docs/en/api/rate-limits` describes the token bucket algorithm in detail, along with usage tiers and the rate limit response headers. Your organization's actual rate limits appear in the Claude Console at `https://platform.claude.com/spending/rate-limits`.